# On-call questions about Claude Code runner fleet alerts

These answers apply to a fixed fleet of runners, the processes that execute Claude Code cloud sessions in a self-hosted environment. Self-hosted environments are in public beta on Team and Enterprise plans.

**What does `ClaudeRunnersBelowFloor` mean?** For 10 minutes, Prometheus has counted fewer registered, scraped runners than the floor, the number at the end of the expression. Its severity is critical. The rule suits fixed fleets only: an on-demand fleet shrinks with demand and would trigger it whenever demand is low.

```
(count(claude_code_self_hosted_runner_info{namespace="claude-runners"}) or vector(0)) < 2
```

**Where do I look first?** Start with the runner workloads. If every one of them is running, move on to the Prometheus scrape targets, since the count includes only runners that are scraped.

**The floor alert is quiet. Does that show that every runner can poll?** No. A runner that can't poll is still counted by `ClaudeRunnersBelowFloor`. For that reason the sample alerts `ClaudeRunnerPollStale` and `ClaudeRunnerPollErrors` need to stay loaded next to it.

**Another alert uses the same `claude_code_self_hosted_runner_info` series. What is it?** That is the sample rule `ClaudeRunnerVersionDrift`. It counts distinct values of the `version` label instead of counting runners, and it reports that runners are running mixed versions. It carries info severity and fires only after the condition has held for 30 minutes.

```yaml
- alert: ClaudeRunnerVersionDrift
  expr: count(count by (version) (claude_code_self_hosted_runner_info)) > 1
  for: 30m
  labels: {severity: info}
```